Someone who has already set up Anthropic's legal-builder-hub plugin may want to revisit the setup to different depths. To confirm which integrations are connected, the option is `--check-integrations`. To answer the questions for a single part again, it is `--redo <section>`, and to repeat the whole interview it is `--redo` alone. All three are passed to the command `/legal-builder-hub:cold-start-interview` from the anthropics/claude-for-legal repository.